An AWS access key and secret key for Anthropic's Bedrock-backed support chat app come from a newly created IAM user, where IAM is AWS Identity and Access Management. That user gets the `AmazonBedrockFullAccess` policy by way of the "Attach policies directly" option. When the access key is then created, the choice to pick is "Application running on an AWS compute service", and a description is optional. These instructions belong to the Claude Customer Support Agent quickstart.